**I heard MagicSchool moved to an Anthropic enterprise account because of what its developers said in a survey. True?**

That matches the account of Chris Rohlfs, MagicSchool's Staff Data Scientist for AI Trust, Safety, and Quality. While describing the K-12 AI company's adoption of Claude Code, he said that one important measure of impact is a simple question: "when you give developers a choice, what do they use?" He then said that, based on survey results from the engineering team, MagicSchool's leadership upgraded the company to an Anthropic enterprise account. The decision itself was leadership's, and the engineers' survey responses were the basis that Rohlfs gave for it.